The Claude desktop app includes access to Claude Code, Anthropic's coding tool, for users on five plans: Pro, Max, Ultra, Team, and Enterprise. A subscriber on any of these plans can work with Claude Code from the desktop app, which is one of several places Claude Code can be steered and reviewed, along with the terminal, an IDE, Slack, and the web.